Copied activities in the Compliance API Activity Feed (`GET /v1/compliance/activities`) are extra entries created for linked organizations. Sign-ins, sign-outs, and some setting changes are recorded a single time, for the parent organization. The feed then adds a copy for each linked organization that the activity applies to. Every copy carries its own `id`, separate from the original's, and its `organization_id` holds the organization that received it.